**Q: My understanding is that the fraudulent concealment template in Anthropic's litigation-legal plugin treats a duty to disclose as its own element. Correct?**

Yes. In the claim-chart skill's element templates, "Defendant had a duty to disclose" is the second of five baseline elements for fraudulent concealment. The first is concealment or suppression of a material fact. The third is intent to defraud, described as concealing with the purpose of inducing reliance. The fourth is that the plaintiff was unaware and would not have acted as it did with knowledge, and the fifth is damages. These five are a baseline rather than the controlling law: the pattern jury instruction or statute in your jurisdiction controls, and the list should be confirmed against it before mapping.